# Worked example: recovering a review skipped for a repository's budget

Dana contributes to a project through a fork and has no write access to the base repository. On her pull request, Claude posts a comment that starts with "⚠️ Code review skipped". Code Review, the Claude Code pull request reviewer, posts this when the organization's budget can't cover a review; a **Code review declined** check run sometimes appears too.

**Reading the reason.** The comment includes "monthly spend limit for this repository is used up". The repository's monthly spend limit has too little left for another review. The team can wait until spend resets on the first of the month (UTC) or ask an Owner to raise the limit. The Owner raises it.

**First attempt.** With the budget restored, the skipped review is obtained by commenting `@claude review`, under the usual conditions for comment commands. Ravi, another outside contributor, tries it. Claude replies: "No review was started: manual reviews can only be requested by someone with write access to this repository." Claude can send this reply when the pull request isn't the commenter's own. The command needs write, maintain, or admin permission, and for a fork's pull request that permission is measured on the base repository, so Dana's rights on her fork wouldn't count either.

**Second attempt.** Mei, who has maintain permission on the base repository, types the command in an inline comment on the diff. No review starts, because inline comments, review bodies and edits don't trigger one.

**Third attempt.** Mei opens a new top-level comment and begins it with the command:

```text
@claude review
```

A **Claude Code Review** check run titled **Code review queued...** appears.